A disclosure schedule, as Anthropic's claude-for-legal corporate-legal plugin describes it, is a tabular review that has been filtered and reformatted. For that reason the grid written by the `tabular-review` skill, with a row for each document and a column for each data point, can serve directly as input for the schedule. The skill that takes it in and builds that single table is `material-contract-schedule`.